**Q: How will I know that the old release won't accept my migrated database, so that redeploying self-hosted Claude Managed Agents is a dead end?**

The log will contain `cannot downgrade`. On Kubernetes, find it in the migration job's log while Helm waits, where `$server` is your server Deployment's name:

```bash
kubectl -n cma-server logs job/$server-migrate
```

Let Helm fail before you move on. On Docker Compose, run `docker compose logs` if `docker compose up --build -d` fails in the old directory.

Either way, abandon the redeploy and restore your database backup. The refusal leaves the database unchanged, but a restore loses everything written since the backup started.